Suppose you created an MCP tunnel, a research preview feature of Claude Platform, and cannot find it when choosing a server for an agent. Either the tunnel has no active certificate, or your session is open in a different workspace than the one the tunnel was created in. Registering a CA certificate addresses the first cause, and switching the session to the tunnel's workspace addresses the second. Both are filters applied by the agent MCP server picker.